**If I switch off outside email invites for artifacts in our Claude Team org for a while, will everyone have to be invited again afterward?**

People who already accepted won't. On Claude Team and Enterprise plans, turning off Email invitations outside your organization (in Organization settings > Artifacts) blocks access for people your users already invited, but only until you turn the setting back on. Accepted invitations aren't deleted.

Pending invitations are the ones to watch. Each still expires 30 days after it was sent, even while the setting is off, so an unanswered invite can lapse before you re-enable the setting.